Extending the spreadsheet analyst in the assistant-ui × Claude Managed Agents quickstart comes after the base app is working: that is when the project's CLAUDE.md has Claude offer extensions. Exact shapes for an extension are taken from the `/claude-api` skill's `shared/managed-agents-*.md` docs. The change itself goes into `agents/spreadsheet-analyst.md`, and it takes effect in the next session once it has been published as a new version. Publishing uses `ant apply` with only the `--yes` flag:

```
ant apply --yes
```